After long sessions get condensed, a code-refactoring bot starts misremembering variable names and earlier design choices. Its developer wants the automatic summary to concentrate on those details.

In the Claude Messages API, threshold compaction (beta, header `compact-2026-01-12`) summarizes older context at a token threshold, and the `compact_20260112` edit accepts an `instructions` string for a custom summarization prompt. The C# and Go SDKs name it `Instructions`. In Python, the argument looks like this:

```python
context_management={
    "edits": [
        {
            "type": "compact_20260112",
            "instructions": "Focus on preserving code snippets, variable names, and technical decisions.",
        }
    ]
}
```

The text is a full replacement for the default prompt, not an addition to it. Whatever else the developer wants the summary to cover, such as next steps in the refactor, belongs in the custom string too.